Priority Tier, the Claude API service tier whose requests are prioritized over all others, is closed to new purchases: Anthropic no longer sells Priority Tier capacity commitments, and service tiers as a whole are legacy. An organization that already has a commitment can go on using Priority Tier through the end date of its contract. Anyone who needs guaranteed capacity should contact Anthropic sales at https://claude.com/contact-sales.